**Comparison: Three Ways to Get Better Results from `/code-review`**

Teams that want more useful output from the Code Review Plugin, in Anthropic's claude-plugins-official repository, can work on its guidelines, on its command file, or on their own habits around pull requests (PRs).

| Lever | What to do | Purpose |
|---|---|---|
| CLAUDE.md guideline files | Write them specifically and update them based on patterns | Clear guidelines give better reviews |
| `commands/code-review.md` | Add or modify agent tasks | Customizes the review focus |
| PR habits | Include context in PRs; set the review to run automatically in the PR workflow | Context helps the agents understand intent |

The guideline files are the lever for false positives, meaning flagged issues that aren't real. The plugin's README advises making CLAUDE.md more specific about what matters in that situation. It adds that the reader should consider whether the flagged issue is actually valid, since the default confidence threshold of 80 already filters most false positives.

The command file serves a different need, which is changing what the review looks at. Editing it lets a team add security-focused agents, performance analysis agents, accessibility checking agents or documentation quality checks.

A further habit concerns how scores are read. Each issue carries a confidence score between 0 and 100. The README says that issues scoring 80 or higher are usually correct, and it recommends trusting the filtering because the threshold prevents noise.